**Giving a teammate Claude Code through the Console**

When someone in an organization needs Claude Code and entry to the organization's Claude Code workspace, the Claude Console has a role built around that access. Along with those two permissions, it lets the person work in the playground and see MCP tunnels. The role's name is Claude Code User, and it is distinct from the plain User role, which is limited to the playground and viewing MCP tunnels.